**What's the actual math for mapping Claude's screenshot coordinates to my display and back?**

Multiply by the target dimension and floor-divide by the starting one, separately for x and y. For a driver on the beta computer toolset in the Python SDK:

```python
SCREENSHOT_SIZE = (1280, 720)
DISPLAY_SIZE = (2560, 1440)

def to_display(coordinate: list[int]) -> tuple[int, int]:
    x, y = coordinate
    width, height = SCREENSHOT_SIZE
    return x * DISPLAY_SIZE[0] // width, y * DISPLAY_SIZE[1] // height

def to_screenshot(x: int, y: int) -> tuple[int, int]:
    width, height = DISPLAY_SIZE
    return x * SCREENSHOT_SIZE[0] // width, y * SCREENSHOT_SIZE[1] // height

to_display([640, 360])  # (1280, 720)
```

With these sizes, Claude's `[640, 360]` lands on display pixel `(1280, 720)`. The reverse function applies the inverse ratio to the position that `cursor_position` reports. In TypeScript, wrap each division in `Math.floor`. A complete `to_display` should also raise `ToolError` for points outside the screenshot.